**Q: MCP events poll keeps returning a null cursor. What am I supposed to save?**

Nothing. The cursor is normally the server-defined position marker that a client stores and returns on its next `events/poll` call. Replay is optional per event type in the MCP Events extension, though, and SEP-3415 (Final, created 2026-10-05) says a server MAY respond with `cursor: null` for an event type that does not support replay. For such a type the client has no value to persist, and it sends `"cursor": null` on every poll. A null cursor in the response is therefore a permitted answer and not an error. SEP-3415 records the design as it was accepted, so consult the current MCP specification for authoritative requirements.